**So here's a weird one. I launched Claude Code with `--add-dir` pointing at our shared tooling folder, then edited one of the agent files in there, and my session is still acting like nothing changed. What am I missing?**

You need to restart the session. For a directory passed with `--add-dir` at launch, Claude Code watches only one of the three folders that it loads:

| Folder in the added directory | Watched during the session |
| :- | :- |
| `.claude/skills/` | Yes |
| `.claude/commands/` | No |
| `.claude/agents/` | No |

Your agent file lives in `.claude/agents/`, which Claude Code isn't watching for changes. The same applies to command files, so restart after changing a file in either of those two folders.